A startup founder is counting on a proposed Model Context Protocol (MCP) capability for a product launch. The proposal is close to done but running late, and he hopes the maintainers will hold the specification release for a couple of weeks to fit it in.

That is not how the MCP release cycle works. Under SEP-3398, the process proposal accepted on 2026-10-14, unfinished proposals move to a later cycle and the release date stays where it is. A release-bound proposal must be Final and merged by the soft freeze, the point 2.5 months before release when scope is fixed. Because specification releases occur every six months, generally on the last Tuesday of March and September, his launch plan should allow for the capability arriving in a later release if that deadline is missed.